**Claude API admins: getting to the ZDR terms**

When the organization that creates your user profiles runs on the Claude API, reaching the **Platform Zero Data Retention terms** takes two moves: sign in to the Verification Portal, then pick the organization. Amazon Bedrock users are the exception and start in AWS instead. Because accepting too soon can extend zero data retention (ZDR) to ineligible customers, review traffic separation first. The sign-in address is https://portal.anthropic.com/programs/platform-terms.